For the runbook of a bus-timetable assistant, an engineer needs a quick way to tell whether an admin key can fetch Anthropic's review cases. On Claude Platform these are Safety Cases, served by the beta Safety Cases API. The test is to set `ANTHROPIC_ADMIN_KEY` to the Console Admin API key and list them, here with the Python SDK:

```python
import os
import anthropic

client = anthropic.Anthropic(api_key=os.environ["ANTHROPIC_ADMIN_KEY"])

for case in client.beta.compliance.review.cases.list(limit=100):
    print(case.id, case.status.type)
```

A 200 response is a pass, even when the list is empty. A 401, 403, or 404 means that the key can't list Safety Cases. The runbook's next steps are to check that the whole key was sent, then create another Console Admin API key and try again. If the new key also gets 403 or 404, the API isn't available to the organization.